Each time a new engineer joins Marcus's payments team, he sends a zip file of his Claude Code instructions and shortcuts over chat. The copies drift apart, and after a month no two people have the same ones.

The repository itself can carry the setup. Marcus checks the `.claude/` directory into the repo, covering CLAUDE.md (the project notes that every session loads), commands, and MCP config (the connections to external tools). From then on, anyone who clones the repo gets the same Claude Code setup automatically.

Skills, the reusable prompts that become slash commands, have a second route. They can be packaged as a plugin, which teams install from inside Claude Code with this command:

```
/plugin
```